Which step of last month's outreach got people to write back? Dana, who owns a small firm and uses FINNY, has to answer that before deciding what to change in the next round.

She can put the question to Claude through the FINNY connector, which lets FINNY users work with their account in plain language. The connector lets her review a campaign's results as FINNY's own campaign page shows them. Those results include the people contacted or scheduled, along with messages sent, opens, replies, clicks, and social connections. Rates are broken out by channel and by step, and the step breakdown is the part Dana needs, since it lets her compare one stage of the campaign with another. The connector's tool list includes `get_campaign_performance`.